Does the task come up again and again? Do people often get it wrong? Does it call for specialist know-how? A workflow that draws a yes on any of these questions is worth considering for a Skill that Claude can use. The organization links each such workflow to a role, such as sales, engineering, or finance, and picks its candidates. That selection work is the plan stage for Agent Skills.